Mariana runs a small web agency and wants her three developers to learn Claude Code in a sensible order. So far they have been swapping tips in a chat channel, and nobody has the full picture. She would like one structured path that starts with the basics and ends with tailoring the tool.

Claude Code 101, a course on Claude Academy, fits that need. It groups its lessons into four parts: "What is Claude Code?", "Your first prompt", "Daily workflows" and "Customizing Claude Code". The order runs from an introduction through first use and everyday work to customization. Mariana can point her team to Claude Code 101 among the courses on Claude Academy and have everyone take the four parts in that sequence.